**Fetching the page next to a known batch**

Pagination of Message Batches in the Claude API works by pointing at an object ID, known as a cursor, and asking for the page on one side of it. To receive the results that directly follow the object, send its ID to `GET /v1/messages/batches` in the `after_id` query parameter. To receive the results that directly precede it, use `before_id`. Both List Message Batches parameters are strings, and neither is required.

```
GET /v1/messages/batches?before_id=msgbatch_013Zva2CMHLNnXjNJJKqJ2EF
```